**Storage region status `suspended`**

`suspended` means that Anthropic has withdrawn or paused its approval of customer-owned storage for the Google Cloud project, so the region does not apply the storage control. That control is the setting that assigns your Cloud Storage bucket to each region for Claude on Google Cloud's Agent Platform. The status appears in the `storage.status` map of the Claude API's beta Get Google-Managed Project Data Controls response.